A hobbyist named Marek prefers reading a settings file to memorizing commands. He uses the Telegram plugin for Claude Code and asks what can be configured in one place.

The answer is `~/.claude/channels/telegram/access.json`, which has eight top-level keys. The keys `dmPolicy`, `allowFrom` and `groups` decide who gets through. `mentionPatterns` defines extra text that counts as mentioning the bot. The remaining four, `ackReaction`, `replyToMode`, `textChunkLimit` and `chunkMode`, configure outbound behavior. A complete example looks like this:

```jsonc
{
  "dmPolicy": "pairing",
  "allowFrom": ["412587349"],
  "groups": {
    "-1001654782309": {
      "requireMention": true,
      "allowFrom": []
    }
  },
  "mentionPatterns": ["^hey claude\\b"],
  "ackReaction": "👀",
  "replyToMode": "first",
  "textChunkLimit": 4096,
  "chunkMode": "newline"
}
```

The `/telegram:access` commands edit this same file, and by default the server re-reads it on every inbound message.